A brief change to one repository's **Steward** setting is the fix when Claude Code's PR Steward reports on a GitHub pull request that its billing is missing. An Owner or Claude Ship admin makes the change on a repository that already has PR Steward on, picks a different option other than **Off**, and is free to revert it straight away. The comment that calls for this reads `PR Steward hasn't started: billing for PR Steward isn't set up`.